**When the continuation pauses again**

An agent built on the Claude Messages API gives Claude web search, receives an unfinished turn, sends the content back, and receives another unfinished turn. A one-time `if` statement handles the first stop and misses the second. Agent code that uses server tools, the tools that the API runs itself, should therefore check `stop_reason` on each response inside its loop and continue every time the value is `pause_turn`.